The integration-management skill in the corporate-legal plugin of Anthropic's claude-for-legal repository is a tracker for post-closing M&A integration. Its Mode 1, called Initialize, is run with this command:

```
/corporate-legal:integration-management --init [--deal [code]]
```

Initialization has three steps. The skill directs Claude to load the deal context, read whatever deal inputs are available, and build a workplan divided into Day 1, Day 30, Day 90 and Day 180 phases.